Suppose a script of yours should run ahead of every Bash tool call in Claude Code. Add this hook to settings.json:

```json
{"hooks": {"PreToolUse": [{"matcher": "Bash", "hooks": [{"type": "command", "command": "~/.claude/hooks/check-bash.sh"}]}]}}
```

The `command` field holds the script's path, and `"type": "command"` marks the handler as a command. Setting `matcher` to `Bash` selects Bash tool calls. The timing, before the call happens, comes from placing the group under the `PreToolUse` event.